A podcast production app has an agent configured with both tools and skills. For a brainstorming mode, the developer wants talk only, so he empties the tool list for that run. The request comes back with a 400 error.

In Claude Managed Agents (beta), an `agent_with_overrides` object changes an agent's configuration for one session. Clearing `tools` in it is rejected when the session's effective `skills` is non-empty, because skills require the `read` tool. The effective value is what the session ends up with, including skills inherited from the agent. When no skills remain, either `null` or an empty array clears `tools`.

Since `skills` can always be cleared, this Python request empties both:

```python
brainstorm = client.beta.sessions.create(
    agent={
        "type": "agent_with_overrides",
        "id": agent.id,
        "skills": [],
        "tools": [],
    },
    environment_id=environment.id,
)
```

A session that keeps its skills needs the `read` tool in its tool list.